**Getting a left-out plugin's hooks to run in Claude Code**

You want the hooks of one plugin, but another enabled plugin with the same manifest name, from a different marketplace, runs its hooks instead. Take the competing copy out of play by disabling or uninstalling it; disabling isn't possible if your organization's managed settings turn that copy on. The running Claude Code session then needs `/reload-plugins`, which registers the surviving copy's hooks and removes the **Errors** tab note in `/plugin` that v2.1.296 and later display.